**The Enterprise Admin Console for Claude Desktop 3P**

Claude Desktop 3P is a deployment of Claude Desktop in which model requests go to the organization's own inference provider. Such a deployment needs a way to deliver its configuration to users. An organization can deploy an MDM (mobile device management) profile or run a bootstrap server. The Enterprise Admin Console replaces that work: Anthropic hosts the configuration, and administrators manage it centrally in a browser.

In a console deployment the app keeps two separate connections. The first concerns identity and settings. A user signs in to Claude Desktop with a work account, and the app downloads the settings that apply to that user. The second carries the actual work, because the app sends every model request to the organization's inference provider.

Data divides along the same line. Prompts, responses, and files go to the provider. Anthropic holds the organization's user list and the settings that administrators save.

Sending inference elsewhere does not remove the need to reach Anthropic. Devices must be able to reach `api.anthropic.com` at every launch and for as long as Claude Desktop runs, and usage analytics reports go to the same host. This requirement comes on top of the hosts in the Firewall rules list for Claude Desktop 3P.

The console has one limit that affects planning. By itself, it doesn't keep a device on the organization's settings. Administrators who want that assurance add device, network, and provider controls of their choosing, and they put those controls in place before the first user signs in.